Skipping a repeat of finished server tool calls is possible when a Claude Messages API request is refused midway through its answer. The retry appends the refused `content` as a single closing assistant message, includes the fallback credit token, and the fallback model writes onward from where the text stopped. This route depends on a signal in the refusal. Under the `fallback-credit-2026-07-01` beta, check that `stop_details` has `fallback_has_prefill_claim` set to `true`.